Users of an interactive terminal program should learn at startup that it comes with absolutely no warranty and is free software, according to advice in the GNU General Public License version 3. The suggested short notice mentions two hypothetical commands, 'show w' and 'show c', that display the relevant parts of the license, though real command names may differ. For a GUI interface, an "about box" does this job. The advice belongs to the appendix "How to Apply These Terms to Your New Programs", included in the anthropics/skills third-party notices.